The **CA fingerprint check** for a wrong Claude Enterprise MCP tunnel covers more than the installs that are running. You print the certificate authority (CA) fingerprint of the install whose domain or ID you corrected, and also that of the wrong tunnel's installs, stopped ones included. Each fingerprint is printed using that install's own install name. If another install on the wrong tunnel prints a matching fingerprint, the corrected install's CA stays there.